**Q: I remember Claude Code's disabled `/feedback` message telling me to contact my admin, and I thought only a policy could trigger it. Has something changed?**

Two things changed between versions. Before Claude Code v2.1.302, the full message read:

```text
/feedback is disabled by your organization's policy. Contact your organization admin to enable it.
```

The current message follows the first sentence with a pointer to https://github.com/anthropics/claude-code/issues and a warning that issues are public. It can also appear as the first sentence alone.

The causes changed too. Before v2.1.319, an earlier refusal by the feedback service didn't produce the message. Now, if the service refused a report you sent, `/feedback` and `/bug` can show it for seven days from that refusal on that machine, on every plan.